# Split domains in a Claude parent organization

A split domain is a verified email domain that signs in to Claude through more than one identity provider. An identity provider here is one SSO application, such as an app integration in Okta or an enterprise application in Microsoft Entra ID, together with its SCIM provisioning if directory sync is used. Split domains are in beta for parent organizations enrolled in centralized management, on Enterprise plans and Claude Platform.

The feature affects sign-in and nothing else. It does not separate data, and it does not decide which child organization a person lands in.

A typical case is one domain that spans two regions. At the fictional Northwind Traders, everyone has a northwind.com address, but US staff use Okta and European staff use Microsoft Entra.

What a person sees depends on how many of the domain's identity providers are offered to them. With two or more, entering an email address on claude.ai, platform.claude.com or admin.claude.com leads to "Choose your identity provider", with one named button for each. Claude Desktop and Claude Mobile present the same choice. With only one, the person goes straight to it.

Two settings under **Single sign-on** on each identity provider's page control who sees it: **Who can sign in with this identity provider?** and **Show this identity provider on the sign-in page?** The first defaults to "Everyone at its domains". Its alternative, "Only people in its SCIM directory", is how Northwind makes each region see only its own identity provider.

Identity provider names are public. When users at a domain can choose between two or more, anyone who knows the domain can read the names without having an account. The directory-only option also lets anyone learn whether an email address is in that directory by typing it on the sign-in page.